Support cases at a 3D printer manufacturer arrive as a zipped folder of logs plus a raw memory dump. The developer's pipeline unpacks the first and converts the second to text before an agent ever sees them.

Claude Managed Agents (beta) can take both as they are. The agent can extract archives such as `.zip` and `.tar.gz` using bash, and it can process binary files with appropriate tools. In the Python SDK on the Claude API, the developer uploads and mounts the originals:

```python
logs = client.files.upload(file=Path("logs.zip"))
dump = client.files.upload(file=Path("crash.bin"))
session = client.beta.sessions.create(
    agent=agent.id,
    environment_id=environment.id,
    resources=[
        {"type": "file", "file_id": logs.id, "mount_path": "/logs.zip"},
        {"type": "file", "file_id": dump.id, "mount_path": "/crash.bin"},
    ],
)
```

Both land under `/mnt/session/uploads/` as read-only copies. A diagnosis saved to `/mnt/session/outputs/` becomes available through the Files API, scoped to the session.